**Can I cache the contents of `CLIENT_ASSERTION_FILE` in memory when my server boots? Reading a file per request feels wasteful.**

Read it each time. In Linked billing (beta on the Claude API), requests to `auth.claude.com` authenticate with a client assertion. This is a JWT that your identity provider issues for your OAuth app's **Expected audience**, and `CLIENT_ASSERTION_FILE` names the file where it's stored. The JWT in that file rotates, so a copy taken at boot goes out of date once the file changes. Anthropic's Linked billing samples that use `CLIENT_ASSERTION_FILE` reread it for every request for that reason, and your server should do likewise before each call to `auth.claude.com`.